**Searched the connectors directory for Shop Pay. Nothing. Is it broken?**

Nothing is broken. Shop Pay, Shopify's wallet, isn't listed in the connectors directory because it's built into Claude Duet, so you connect it from inside Claude Duet.

Select your avatar in Claude Duet, pick the option to connect payments, and choose Shop Pay. On mobile you can also select it from the recommended connectors list. After that, sign in to your Shop Pay account and approve access. Keep in mind that Claude Duet is a research preview for Pro and Max plans in the US, and Shop Pay isn't available in Claude, Cowork, or Claude Code for now.